**Which portal steps a returning admin can skip**

A sports-league scheduling company is adding a second AWS account for club clients. Its admin went through Anthropic's portal last quarter, the browser still remembers her, and the account shows as connected. She asks which parts she may leave out this time.

For zero data retention (ZDR) on Amazon Bedrock, just one. Within 10 minutes of the Anthropic Verification Portal opening, she does this:

1. Signs in to the chosen organization, despite the existing browser session.
2. Links the AWS account, despite the existing link to that organization, and picks **Customer use** if the portal asks about its purpose.
3. Accepts the **Platform Zero Data Retention terms**.

Step three is the skippable one, and only when the company has already accepted those terms; linking is then enough. If the terms are needed and the portal doesn't display them, she contacts the Anthropic account team.